Three Canva API features require an Enterprise account: reading brand templates, autofilling brand templates and uploading assets to the brand kit. User asset upload is less restricted and works on Pro, Teams and Enterprise, though not on Free. Creating designs and listing one's own designs work on all four tiers. This breakdown is the tier requirements table of the Canva API reference used by canva-creator, a skill in Anthropic's small-business plugin.